The most capable model that Anthropic had opened to all customers, by the company's own description at the time of the announcement, was Claude Fable 5. Anthropic presented it as a Mythos-class model "that we've made safe for general use." That wording is the company's claim about its own model. Developers refer to Claude Fable 5 by its model ID, the string that names a model, which is `claude-fable-5`.